How much accuracy does extra waiting buy compared with `low` effort? For one Claude Opus 5.5 agent on the Claude API, a typical task lasting 1.2 to 3.2 times as long as at `low` came with 11.0 more points on Anthropic's physics problems, 9.2 more on DRACO deep-research tasks and 2.5 more on Humanity's Last Exam. The configuration behind those numbers kept effort at the `medium` default and showed the model elapsed time, using a sentence that says time matters plus a running clock in seconds.